# How to find out which organization a Claude API key belongs to

A developer who holds a Claude API key can ask the API itself which organization the key is tied to. The tool for this is Get Current Organization, a beta endpoint at `GET https://api.anthropic.com/v1/organizations/me`. The request has to be authenticated with the key in question, since the answer describes that key's organization.

**1. Make the key available.** Store it in the shell environment variable `ANTHROPIC_API_KEY`, which the command below reads.

**2. Send the request.** With curl, the call is:

```bash
curl https://api.anthropic.com/v1/organizations/me \
    -H 'anthropic-version: 2026-10-21' \
    -H "Authorization: Bearer $ANTHROPIC_API_KEY"
```

The key travels as a bearer token, meaning that it follows the word `Bearer` in the `Authorization` header. That header is wrapped in double quotes so that the shell substitutes the key for `$ANTHROPIC_API_KEY`.

**3. Read the answer.** The documented example of a 200 response holds `id`, `name` and `type`:

```json
{
  "id": "12345678-1234-5678-1234-567812345678",
  "name": "Organization Name",
  "type": "organization"
}
```

Look at `name` to recognize the organization, and at `id` for its identifier.

To check a second key, put that key in `ANTHROPIC_API_KEY` and run the same command again. The URL stays the same for every key.